A bootcamp student has signed in to GitHub over HTTPS but never created an SSH key. His instructor sends the class `/plugin marketplace add your-org/your-marketplace`, and he wants Claude Code to use the HTTPS login he already has.

With the `owner/repo` form, Claude Code normally probes `ssh -T git@github.com` first. On a machine with no GitHub SSH key, he can set this environment variable to skip the probe and clone the marketplace over HTTPS:

```
CLAUDE_CODE_PLUGIN_PREFER_HTTPS=1
```

The variable matters for individual plugins too. Users without a GitHub SSH key need it when a marketplace entry has a `github` source, or a `git-subdir` source written as `owner/repo`. For a private repository, the HTTPS credential must already be stored, because Claude Code does not let the credential helper prompt.